"The notification arrived, but where is the session?" asks a developer building a bookkeeping assistant on Claude Managed Agents. She expected the POST from Anthropic to include the session's details so she could email the customer straight from it. The body holds little more than a type and some IDs.

That is how Managed Agents webhooks are designed. A webhook is a POST that Anthropic sends to your HTTPS endpoint when a resource changes state, and its payload is thin: the event type and resource IDs only. The handler gets current state by fetching the resource after the event arrives.

In the Python SDK, once `client.beta.webhooks.unwrap()` has returned the verified `event`, the fetch looks like this:

```python
data = event.data
if data.type == "session.status_idled":
    session = client.beta.sessions.retrieve(data.session_id)
    notify_user(session)
```

Here `notify_user` is her own function, and it works from the retrieved session.